**When the multi-agent coordinator pattern fits**

The multi-agent coordinator pattern in Claude Managed Agents (beta) puts one coordinator agent over several specialist subagents. It suits work made of steps that each rely on a different source and call for a different kind of judgment. The Claude Cookbook illustrates this with a tailored sales proposal. One step researches on the web what companies in the prospect's segment typically prioritize, another selects two relevant case studies from a library, and a third models pricing from an internal rules sheet. Each step goes to its own specialist, and the coordinator assembles the proposal.